One round of account research serves every meeting that a rep has with the same company in a given week. What sets those meetings apart in the brief is who attends each one and what its objectives are. This approach, researching once, sharing across meetings and differentiating by attendees and objectives, is an edge case rule given to Claude in the briefing guide for the weekly-prep-brief skill of the partner-built Common Room plugin.